The `/pdf-viewer:sign` command in Anthropic's PDF Viewer plugin (GitHub repository anthropics/knowledge-work-plugins) carries a disclaimer about what it produces. It places an image of the user's signature on the PDF page, and that image is not a certified or cryptographic digital signature. The disclaimer ends with this direction: "For legally binding e-signatures, use a dedicated signing service."